**Trailing slash and `{session_id}` in a skills folder URI**

Anyone comparing or parsing the S3 location of an agent's skills in Terraform should expect exactly one `/` at the end of the value. If the location contains the text `{session_id}`, that text comes back just as it was written. These details apply to the read-only string `skills.s3_mount.s3_uri`, which the Anthropic Terraform provider (public beta) exposes on its `anthropic_beta_bedrock_agent` data source for Managed Agents agents on Amazon Bedrock.

```
skills.s3_mount.s3_uri
```